Getting Claude's help with one specific passage in Claude Academy takes two steps. The learner first selects the text in the lesson, which brings up a toolbar, and then clicks an option in it: "Visualize" for a diagram, "Quiz me" for a self-test, or "Ask Claude" for a question. Learners in a Team or Enterprise organization can do this once Claude in Academy has been enabled by an owner.